A developer who wants a modified version of Anthropic's skill for launching agents on Claude Managed Agents can make one by forking the code and adapting it, subject to the terms of the Apache 2.0 license. Sending those changes back is not an option, since external pull requests and issues are not accepted. This arrangement is set out in CONTRIBUTING.md in the GitHub repository anthropics/launch-your-agent, which contains the Claude Code skill.